The organization-wide maximum for Claude Managed Agents scheduled deployments is 1000. A scheduled deployment is the beta object, available under the `managed-agents-2026-04-01` header, that bundles an agent, an environment and a cron schedule, and starts a session each time the schedule fires. The count applies to the organization as a whole. Going beyond 1000 means contacting Anthropic support to ask for more.